**Existing participants' videos missing after joining late**

A user who enters a Zoom Video SDK for Web session after it has started does not get the other participants' videos by default. Those peer videos do not auto-render, according to the video-sdk/web skill in the Zoom plugin, and displaying them is the app's responsibility. The app has to go through the session's users by hand and attach their video. The two methods involved are `getAllUser()`, which the app iterates over, and `attachVideo()`.